# Worked example: an afternoon in a local Code session

Priya uses Claude Desktop v18.19841.1, released on 2026-12-01, on macOS. She has two Code sessions, both of which she started herself: a local one for her API and another for the web client.

**Adjusting settings.** She wants to change Claude Code's `settings.json` on her computer, so she opens Settings and goes to Claude Code, where this release added editing of that file. The option is there for her because her deployment isn't third-party, `allowedWorkspaceFolders` isn't set, and no HIPAA restriction applies. Any one of those would make it unavailable.

**Bringing in the second session.** Working in the API session in Accept edits mode, she asks Claude to open the web client session beside it in split view. Earlier versions let Claude open only sessions that it had started. This release extended that to her other Code sessions. Claude asks her first, as it does in Manual, Accept edits and Plan modes. Before agreeing, she considers that opening a session can start it and continue its work, the same as if she opened it herself.

**Answering a tool's approval card.** Later, a card asks her to allow a tool. She presses a number key and nothing happens, because after this release number keys answer such a card only while it has keyboard focus. Her message box is empty, so she presses Cmd+Enter, which allows. The shortcut usually no longer needs a second press. Esc from the empty box would have denied. A colleague on Windows or Linux would press Ctrl+Enter in the same spot.